Mei, a backend developer at a property management company, is writing type definitions for a reporting tool. She wants to separate company add-ons from those that individual employees own, and she needs to know how many cases her code must branch on.

In the Claude API's organization Plugins resource, three types are relevant, and each has two cases:

```
PluginOwnerType = "organization" or "user"
PluginOwner = PluginOwnerOrganization or PluginOwnerUser
PluginActor = PluginUserActor or PluginAPIActor
```

`PluginOwnerType` is a string value, either `"organization"` or `"user"`. `PluginOwner` follows the same split with `PluginOwnerOrganization` and `PluginOwnerUser`. `PluginActor` is a separate type with a different pair, `PluginUserActor` and `PluginAPIActor`. Mei writes three two-way branches and keeps owners and actors apart, since the organization appears only among the owner forms and the API only among the actor forms.